"Made by Anthropic" is a label in the Claude connector directory (claude.com/connectors) that marks connectors hosted on Anthropic infrastructure. With the exception of Microsoft 365, these connectors are available only in standard Claude Desktop, not in Claude Desktop on 3P. Directory connectors without the label can be deployed as managed MCP servers in Claude Desktop on 3P, as can any other public or internal MCP server that users' devices reach over HTTPS.